Four Couchbase jobs each have a dedicated skill: designing document models (`couchbase-data-modeling`), configuring the MCP server (`couchbase-mcp-setup`), asking data questions in plain English (`couchbase-natural-language-querying`) and tuning slow queries (`couchbase-query-optimizer`). Alongside them comes the Couchbase MCP server, which runs on the user's own computer. Together the server and these four skills make up what is included in the Couchbase plugin on the Claude marketplace.